**Audit logs and the Enterprise recommendation for RIAs**

Audit logs and compliance controls for a regulated firm come with only one Claude plan, Enterprise, according to Anthropic. That is why Anthropic points Registered Investment Advisors, or RIAs, toward Enterprise when they adopt its advisory plugin. Other paid Claude plans can still run the plugin, which is called Claude for Financial Advisors, but Enterprise alone carries those logs and controls.